**When a managed agent's turn yields no text over MCP**

A managed agent can go idle having made only tool calls and written no text, which leaves nothing to relay to the chat user. A result whose `status` is something other than `"idle"` can be blank as well. To see what happened in the session, the TypeScript MCP server quickstart for Claude Managed Agents in anthropics/claude-quickstarts points to `list_events` for the full log. Both situations explain the same symptom: an empty `reply` from `wait_for_idle`, the tool that waits on a turn.